A call from a workflow thread that is waiting on your client can become void in Claude Managed Agents (beta). This happens when the server archives the thread: one that is still running or waiting is stopped first, and its pending call no longer counts. Archiving comes by the end of the dynamic workflow run at the latest, and can come sooner, once the thread has returned its result or the run has finished with it. The archived thread's status is then `terminated`.